**Q: I'm building a dashboard that buckets the refusals that never got retried. Is there a field I can group on?**

Group on `stop_details.recommended_model`. Server-side fallback (beta header `server-side-fallback-2026-07-01`) lets the Claude API retry a refused request on another model, and this field is your clue when that retry didn't run.

If it holds a model name, that is the fallback model, and it was rate limited or overloaded. A `null` value is less specific because five causes share it: a workspace rate limit of 0 on the fallback model, an excluded refusal category, default routing with no model for the category, a tool-use block still open in a stream, or a declined compaction summary. In every one of these cases the response is the previous model's refusal.